"Let end customers apply for zero data retention" names one of the paths for Claude API user profiles. It is for organizations that Anthropic has told that their end customers, the customers who use Claude through their product or platform, apply to Anthropic for zero data retention (ZDR). If that describes you, you don't check end customers' eligibility yourself. A separate path covers organizations that offer ZDR and do have to check which end customers are eligible.